**When the review turns up serious problems, does the summary for the business owner get longer?**

It stays at two paragraphs. Under the stakeholder-summary skill in the commercial-legal plugin of Anthropic's claude-for-legal repository, a review with 🔴 or 🟠 issues produces a summary marked NEEDS CHANGES. The first paragraph still says what the agreement is. The second changes purpose and covers what legal is pushing back on and why. It states how many things are going back to the counterparty, describes the main issue in plain English, and gives a realistic assessment of the outcome. The skill's sample assessments are "They'll probably agree" and "This might be a sticking point — will keep you posted."